The `/commercial-legal:customize` skill in Anthropic's claude-for-legal repository has a guardrail named "Flag guardrail degradation." It applies when a user asks to turn off a safeguard, for example by dropping the `[review]` flag, skipping the privilege header, or removing `[verify]` tags. Claude is to explain what that safeguard protects against and confirm that the user understands the trade-off. The skill describes the `[review]` flag, source attribution tags and `[verify]` tags on cited statutes as "load-bearing" and says they should not be removed.